**`OutputConfig.Effort` paired with `Thinking` (Claude API, C# SDK)**

`OutputConfig.Effort` and `Thinking` work as a pair for cost-quality control. The first picks an effort level out of `Effort.Low`, `Effort.Medium`, `Effort.High` and `Effort.Max`. The second is given `new ThinkingConfigAdaptive()`, which selects adaptive thinking. Both are set on one and the same request, with the effort level nested inside an `OutputConfig` object.

```csharp
new MessageCreateParams {
    Model = "claude-opus-5-6",
    MaxTokens = 16000,
    Thinking = new ThinkingConfigAdaptive(),
    OutputConfig = new OutputConfig { Effort = Effort.High },
    Messages = [new UserMessageParam { Content = "Find the bug in this algorithm." }],
}
```